**Q: We're new to the Navan plugin for Claude. A colleague told me it has just one generic card lookup for admins. Is that all there is?**

No, your colleague undercounted. The Navan plugin's listing in the Claude marketplace shows six admin card tools, which fall into three pairs of a search tool and a read tool:

- Cards: `expense___admin_searchCards` and `expense___admin_readCard`
- Purchase cards: `expense___admin_searchPurchaseCards` and `expense___admin_readPurchaseCard`
- Purchase card requests: `expense___admin_searchPurchaseCardRequests` and `expense___admin_readPurchaseCardRequest`

In each pair the search tool's name is plural and the read tool's name is singular. All six carry the `expense___admin_` prefix, and none of the listed manager or user tools has "card" in its name. Cards are also among the data the listing says users can query and analyze via Claude.